# 510(k) and De Novo Research Tracks Compared

The clinical-trial-protocol skill, a Claude Code skill in Anthropic's anthropics/healthcare GitHub repository, drafts preliminary clinical trial protocols. Its reference file `01-research-protocols.md` gives Claude separate research tracks for medical devices. Two of them differ mainly in whether predicate devices can be found to serve as comparisons.

| | 510(k) Research Track | De Novo Research Track |
|---|---|---|
| Step | 2A.3b | 2A.3c |
| Applies to | Class I/II devices with predicates | Novel devices |
| FDA database | 510(k) Database | De Novo Database |
| Search term | Device type | Device type or similar mechanism |
| Records reviewed | 3-5 recent predicates | Relevant De Novo grants |
| Identifier | K-number | DEN number |

In the 510(k) track, Claude is told to favor predicates from the last 5-10 years that have a similar indication. Each predicate's record holds its device name, manufacturer, clearance date and indications for use, plus technological characteristics (design, materials, mechanism). The record also notes whether clinical data was required, its type and sample size, and whether bench, animal or human testing was performed.

The De Novo track gathers the reasoning behind a classification. Besides the device name, Claude extracts the Class I or II decision, any special controls imposed if the device was Class II, the clinical evidence required (study designs and sample sizes), and the rationale for the low-moderate risk determination.

Both tracks lead to Step 2A.4, IDE (Investigational Device Exemption) Risk Determination, which covers all device pathways. There the skill has Claude weigh Significant Risk (SR) against Non-Significant Risk (NSR) under 21 CFR 812.3(m), then write a rationale that cites the specific criteria and analyzes precedent.